Three workspaces serve a ski resort's guest-messaging product, each set up at a different time with its own data retention arrangement. The developer wants to know which of them can take the company's encryption key before scheduling the rollout.

On Claude Platform, a customer-managed encryption key (CMEK) can be attached to just two kinds of workspace:

- one with **Standard data retention**, which is 30 days
- one that uses Enterprise Frontier Safeguards (beta)

This is how CMEK is constrained with respect to zero data retention (ZDR): a ZDR workspace that meets neither condition can't have a key attached. The practical step is to check each of the three workspaces against those two conditions and to plan the key only for those that meet one.